**I'd like only one repo, and only its release branch, to get Claude API tokens from GitHub Actions. Is that one setting or two?**

With a wildcard prefix it takes two, both in the `match` block of your Workload Identity Federation (WIF) rule. The repository prefix `repo:your-org/your-repo:*` keeps the organization's other repositories out. A `ref` entry under `claims` then keeps out pull-request runs and feature branches of that repository:

```json
"match": {
  "subject_prefix": "repo:your-org/your-repo:*",
  "audience": "https://api.anthropic.com",
  "claims": {
    "ref": "refs/heads/main"
  }
}
```

The example pins `refs/heads/main`, so put your release branch there if you ship from a different one. Pick a protected branch for this value.